**Chat and Cowork unified setting (Team and Enterprise)**

**Chat and Cowork unified** is a setting under **Organization settings > Capabilities** (claude.ai/admin-settings/capabilities) on Claude's Team and Enterprise plans. It controls the unified Claude experience, which combines chat and Cowork, and an Owner or Primary Owner manages it. MCP App entry points require that experience. An entry point is a mark on a connector tool that lets people open its app from the Artifacts page, so members who lack the unified experience don't see those apps listed.